Can two observability platforms both receive the OpenTelemetry spans of one Claude API request? They can, when each has an enabled destination whose workspace coverage includes the workspace in which the request runs. The same holds for a Managed Agents session. Routing follows the workspace of the activity: the Claude API delivers spans to all enabled telemetry destinations covering it, where a destination is the saved OTLP endpoint and its authentication details.